Helen is adding two buttons to her research lab's Go dashboard for bulk Claude jobs, one labelled "Stop" and one labelled "Remove". Her first draft wired both to the same call.

Anthropic's Go SDK treats these as separate operations on a beta message batch. `client.Beta.Messages.Batches.Cancel` calls POST /v1/messages/batches/{message_batch_id}/cancel, takes an `anthropic.BetaMessageBatchCancelParams` body, and returns `*anthropic.BetaMessageBatch`. `client.Beta.Messages.Batches.Delete` calls DELETE /v1/messages/batches/{message_batch_id}, takes an `anthropic.BetaMessageBatchDeleteParams` body, and returns `*anthropic.BetaDeletedMessageBatch`.

```go
batch, err := client.Beta.Messages.Batches.Cancel(ctx, messageBatchID, cancelBody)
deleted, err := client.Beta.Messages.Batches.Delete(ctx, messageBatchID, deleteBody)
```

Helen connects "Stop" to `Cancel` and "Remove" to `Delete`. Both take the batch ID as a string, but their params types and return types differ, so each button gets its own handler.